**Can I put `fallbacks` on requests inside a Claude API batch so refusals retry automatically?**

No. Batches don't accept `fallbacks`, the parameter for server-side fallback to another model. How the failure appears depends on whether you're using a `server-side-fallback` beta:

- **With the beta:** the batch isn't created. You get a 400 error that identifies the offending request.
- **Without the beta:** the request carrying `fallbacks` is returned as an errored result.

Leave the parameter out of batch requests. Refused items then come back with `result.type: "succeeded"` and `stop_reason: "refusal"` in the message, which is how you find the ones to retry.